**Beta stage in SEP-3392: a SEP to enter, none to iterate**

Beta is the maturity stage that follows Experimental for Model Context Protocol (MCP) extensions under SEP-3392 (Extension Lifecycle, created 2026-09-25). Entering it requires an Extensions Track SEP, because Beta is the first stage at which the MCP project's name stands behind an extension. Changes made inside Beta need no SEP and proceed with Extension Maintainer approval. Sending every change through Core Maintainer review would bottleneck extensions on a process that already takes months.